# Questions and answers: preparing to use the Spend Limits API with cost data

*Why would a Claude Enterprise administrator call two APIs to manage spend?*

Each one answers a different question. The cost endpoint of the Usage and Cost Analytics API reports what the organization spent over a date range, and it can group that spend by member. The Spend Limits API reports the cap that applies to a member. The usual order is cost first, to pick out the members worth examining, and then `GET /v1/organizations/spend_limits/effective` to read the limit that governs each of them.

*Can a Claude Console organization do this?*

No. The Spend Limits API serves Claude Enterprise organizations only and is not available to Claude Platform (Claude Console) organizations.

*Does the job need two keys?*

One Enterprise Admin API key is enough, provided that it holds the scopes of every API the job calls. The cost endpoint needs `read:analytics`. Spend Limits `GET` endpoints need `read:spend_limits`, and its `POST` and `DELETE` endpoints need `write:spend_limits`. The organization's primary owner chooses the scopes when creating the key, so work out the full set before asking for one.

*Do the two APIs express money the same way?*

Yes. Every monetary value on both APIs is a decimal string in minor units, such as cents. An `amount` of `"75000"` in USD is $750.00.

*How does a job make sure that it has seen the whole organization?*

Both APIs split results into pages linked by an opaque cursor, a value that the client passes along without interpreting it. Set `limit` explicitly and go through every page. A job that stops after the first page can miss members.